**Q: Our in-house authorization server is older and never implemented PKCE. I thought PKCE was optional. Will it work for a Claude MCP connector?**

No. Claude includes a PKCE `code_challenge` with `code_challenge_method=S256` in every connector authorization request. If your authorization server doesn't implement S256 PKCE, the flow fails at the token endpoint, and Claude shows "Authorization with the MCP server failed." Implementing it is one half of the job. The MCP authorization spec also requires authorization servers to advertise support in their metadata, so that spec-compliant clients can verify it before they start the flow:

```json
"code_challenge_methods_supported": ["S256"]
```

Add S256 support to the server and publish that field.